Does the Rust client for the Claude API have the method you need, and is there a whole program showing it in use? Both questions can be checked locally once Anthropic's beta SDK, the `anthropic` crate, has been installed. Open the crate's source below `~/.cargo/registry/src/`. Complete programs are collected in `examples/`, while the full inventory of methods is in `api.md`.